Spend limits, rate limits and, for US-only inference, data residency settings need a review before traffic moves into a freshly created Claude workspace, because nothing is copied from existing workspaces. Companies that signed zero data retention (ZDR) terms outside the Verification Portal have one more step: they ask their Anthropic account team before sending any traffic through it. These checks apply to each new workspace created to split ZDR traffic on the Claude API, Claude Platform on AWS, or Claude Models on Google Cloud (Anthropic managed).